**`EventType`**

`EventType` is the TypeScript union that lists what a listener (an event-driven script) can react to in the email-agent demo of Anthropic's claude-agent-sdk-demos repository. It has six values. Five concern mail: a new email arriving, the user sending one, and an email being starred, archived or labeled. The sixth, `scheduled_time`, is time-based and uses cron.

```typescript
export type EventType =
 | "email_received"        // New email arrives
 | "email_sent"            // User sends an email
 | "email_starred"         // Email is starred
 | "email_archived"        // Email is archived
 | "email_labeled"         // Label added to email
 | "scheduled_time";       // Time-based (cron)
```